# True or false: five claims about Claude Platform releases in early 2026

**1. "Anyone with an API key could sign up for Claude Mythos Preview."**
False. Claude Mythos Preview was announced on April 7, 2026, as a gated research preview for defensive cybersecurity work under Project Glasswing, and access was by invitation only.

**2. "The Messages API on Amazon Bedrock needed a different request format."**
False. The Claude in Amazon Bedrock (`bedrock-mantle`) endpoint at `/anthropic/v1/messages`, released in research preview on April 7, 2026, accepted the same request shape as the first-party Claude API. It ran on AWS-managed infrastructure with zero operator access. At that launch the region was `us-east-1`, and customers asked their Anthropic account executive for access.

**3. "Requests using the 1M token context window kept their own rate limits."**
False from March 13, 2026. Anthropic removed the dedicated 1M rate limits for all supported models on that date, and standard account limits then governed every context length.

**4. "Claude Haiku 3 was retired on February 19, 2026."**
False. February 19 was the deprecation announcement for `claude-3-haiku-20240307`. Its retirement was scheduled for April 20, 2026, and the recommended replacement was Claude Haiku 4.5.

**5. "With the advisor tool, most tokens were generated at the faster model's rates."**
True. The advisor tool, launched in beta on April 9, 2026, coupled a faster executor model with a higher-intelligence advisor model that offered strategic guidance in the middle of generation. The bulk of token generation happened at executor-model rates, and long-horizon agentic workloads got close to the quality the advisor would reach working solo. Requests had to include the `advisor-tool-2026-03-01` beta header.